Four requests land on the desk of a bioinformatics core manager in one week. One group wants its cells placed on an existing atlas, another wants to grow an atlas with new data, a third has no trained model at all, and a fourth has samples that look nothing like the atlas.

A decision table in `scarches_mapping.md`, the scArches reference of the scvi-tools skill in Anthropic's bio-research plugin (knowledge-work-plugins repository), gives an approach for each. scArches means single-cell architecture surgery, and the query is the new dataset.

To map a query to an existing atlas, it recommends scArches query mapping. To extend an atlas with new data, it recommends scArches model surgery. When no pre-trained model is available, it says to train scANVI from scratch. When the query is very different from the reference, it says to consider retraining. So scArches is the recommendation for only the first two groups.